**Some of our agents are still on Claude 4-era models, and a few use Haiku. Which of those could use async tools in Claude Managed Agents?**

From before the Claude 5 generation, only Claude Opus 4.8 is listed as supported. Within the Haiku family, only Claude Haiku 5.5 is listed. An agent on any other pre-5 model or any other Haiku version falls outside the supported list for async tools, the beta feature that lets an agent keep responding while its tool calls run.

Platform choice doesn't narrow these two models. You can use Claude Opus 4.8 (`claude-opus-4-8`) or Claude Haiku 5.5 (`claude-haiku-5-5`) with async tools on the Claude API, on Claude Models on Google Cloud (Anthropic managed), and on Claude Platform on AWS.